A settled model×effort walk should stay settled. In an eval-driven search to cut a Claude app's cost, the walk probes cells, meaning pairings of a model with an effort level, and it finishes on an incumbent once no unprobed cell projects cheaper and the extension trigger is quiet. Running additional cells after that point just "to be sure" is not part of the procedure. One route remains for buying information from outside the walk: the declared quality-reference cell.